agency-data-scope-register is one of the skills in SEO Toolkit & AI Visibility - Automations.app, a plugin in the Claude marketplace. The plugin's listing says the skill plans client search analysis with verified owner permissions and separate datasets. It takes five inputs: client-approved sources, exact properties, user roles, use purpose and retention rules.